**A convenient shortcut that leaks test transcripts**

Pointing a subagent at a folder is quicker than listing files, but in eval hill-climbing of a Claude-powered app it breaks the train/test separation. Test cases are scored every round and are supposed to stay unread by whatever proposes edits. Because the runner records a transcript for all cases, train and test alike, the folder to withhold from the analyzer subagent is `traces/`.